**Slicing a monthly cost export**

A finance analyst receives a monthly Claude cost export from a Go job, then regroups it in a spreadsheet. Her company has several organizations under one parent, and she totals them by hand.

The developer who owns the job should look at two Anthropic Go SDK releases. Version 2.2.0 (2026-10-23) added usage and cost reports by dimension and marked the older reports as legacy, so the job should be checked to see which reports it calls. Version 2.8.0 (2026-11-09) added parent organization filtering and grouping to the usage and cost reports. On 2.8.0 or later, the job can filter to one parent organization or group the results by parent, which replaces her manual totals.

Version 2.2.0 also added support for message threads, which makes it the minimum version for any of the company's Go apps that use them.